**`active_seconds` (Claude Managed Agents, beta)**

`active_seconds` is an optional number (format `double`) inside the `usage` object of a `session.usage` event in Claude Managed Agents. It accumulates the seconds during which at least one of the session's threads was in running status. Concurrent threads do not multiply it, because overlapping activity is counted once. If two threads run during the same 30 seconds, the field grows by 30, not 60. The session's runtime cost is priced on this duration.